Priya leads a data pipeline team and tried to set aside a reported bug by editing an old comment to add the command. Nothing happened. A colleague put the command under a paragraph of explanation, and that failed too.

The pull request review crew, Anthropic's `pr-review-crew` quickstart, is strict about how `/crew dismiss` is written. The command must start the first line of the comment, and an edited comment does not count, so Priya needs a new one:

```
/crew dismiss B2 This path is never reached.
```

The dismissal applies only to a finding, such as B2, that was filed before the comment was written. If she wants to give a better reason, she posts another comment for the same finding, and the later one replaces the earlier. A dismissed name is never given to a new finding.